An animation studio wants its agent's commands to run on the render machines it already owns. On Claude Platform on AWS, the worker process will not authenticate with the environment key copied from the Console, and a dashboard that lists queued work fails too.

The feature is self-hosted sandboxes, in beta on the first-party Claude API and Claude Platform on AWS only. Amazon Bedrock, Google Cloud Vertex AI and Microsoft Foundry do not support it.

Claude Platform on AWS has its own rules. Console environment keys do not work there: the worker authenticates with IAM/SigV4, or with an AWS-Console API key plus `AnthropicSelfHostedEnvironmentAccess`. The dashboard fails because this list endpoint is not supported, though the other work endpoints are:

```
GET /v1/environments/{id}/work
```

The studio should also plan without memory stores, which sessions on self-hosted environments cannot attach on that platform.